Consider an agent that calls the Claude API many times, only ever adds to its history, and carries a long accumulated prompt or large payloads, or else sends over a slow uplink. If its next call always comes before a thread's lifetime runs out, with tool execution and user pauses counted in that gap, it is a good candidate for a message thread. That feature lets every call past the first omit the earlier conversation from its upload.